Anthropic's Data Analyst plugin includes the `/validate-data` skill, which gives brief explanations of several statistical traps. Simpson's paradox is described as a trend that reverses when data is aggregated versus segmented. Look-ahead bias means using future information to explain past events. Where outliers disproportionately affect averages, the skill poses a question for the reviewer: should medians be used instead?